Knowing the black-letter rule and applying it cleanly is what a bar question tests, so multiple-choice practice for the bar should not be pitched as hard as a law school issue-spotter. That view, including the claim that issue-spotters are the more difficult of the two, belongs to Anthropic's bar-prep-questions skill in the claude-for-legal law-student plugin, which tells Claude to write MBE-mode questions at bar-level difficulty.